**In the Eval-Driven Agent Development workshop, once I create the agent with the CLI, the scripts find it automatically, right?**

No, you connect them by hand. In this Anthropic workshop, both the cloud environment and the slide-deck agent are defined in YAML files, and you create them with the `ant` CLI:

```bash
ant beta:environments create < resources/workshop-pptx.environment.yaml
ant beta:agents create        < resources/agent.yaml
```

The workshop's instructions then have you paste the returned IDs into `src/create-slides.ts`, the script that starts a Claude Managed Agents session. The three values to fill in there are `ENVIRONMENT_ID`, `AGENT_ID` and `WORKSPACE_ID`. This step comes before running the agent on any task.